**How do I get a token so my app can post in Zoom chat as the signed-in user?**

The Zoom Team Chat API uses User OAuth in three steps, shown in the Zoom Plugin's API Selection Guide (Anthropic's knowledge-work-plugins repository). Redirect the user to Zoom's consent page, exchange the returned auth code for an access token, then send that token in an `Authorization: Bearer` header.

```javascript
// Step 1: Redirect user to OAuth consent page
const authUrl = `https://zoom.us/oauth/authorize?response_type=code&client_id=${CLIENT_ID}&redirect_uri=${REDIRECT_URI}`;

// Step 2: Exchange auth code for access token
const tokens = await exchangeCodeForToken(code);

// Step 3: Use access token to send messages
fetch('https://api.zoom.us/v2/chat/users/me/messages', {
  headers: { 'Authorization': `Bearer ${tokens.access_token}` }
});
```